**Reference card: the transparency log inclusion endpoint**

*Endpoint:* `GET /v1/compliance/transparency_log/inclusion?leaf_index={index}` on the Compliance API. It belongs to the Access Transparency transparency log, which is in beta, so response shapes can change.

*Purpose:* It returns a Merkle inclusion proof, meaning the hashes that connect one event (a leaf of the tree) to the root hash in a signed checkpoint.

*Parameters*

| Name | Type | Notes |
| --- | --- | --- |
| `leaf_index` | integer, required | Zero or greater. Use the `transparency_log_leaf_index` that the Activity Feed served on the event. |
| `organization_id` | string, optional | It can be left out of the request, as in the call below. |

Leaving out `leaf_index`, or sending anything other than a non-negative integer, produces a `400`.

*Request*

```bash
curl --fail-with-body -sS -G \
  "https://api.anthropic.com/v1/compliance/transparency_log/inclusion" \
  --data-urlencode "leaf_index=41" \
  -H "x-api-key: $ANTHROPIC_COMPLIANCE_ACCESS_KEY" \
  -H "anthropic-version: 2026-10-21"
```

*Response fields (JSON)*

- `type` is the constant string `transparency_log_inclusion_proof`.
- `leaf_index` repeats the position you asked for, `41` in this call.
- `hashes` is an array of base64 strings. They are the sibling hashes of the audit path, starting at the leaf and moving up to the root.
- `checkpoint` is the latest signed checkpoint. The proof verifies against it, and the tree size is read from it.

*Not supported:* You cannot request a proof by activity ID. The index arrives on the event itself, so you always have it. The response also contains no event content: check the proof against the event bytes that you fetched from the Activity Feed.